**Our nightly deployment shows as archived, and our logs have no archive call for it. How else could it get there?**

Look at its agent. A scheduled deployment in Claude Managed Agents (beta, header `managed-agents-2026-04-01`) becomes archived by three routes:

1. **Direct call:** someone runs `client.beta.deployments.archive(id)` in the SDK, or `POST /v1/deployments/{deployment_id}/archive`.
2. **Agent archived:** the deployment is archived automatically in the same operation.
3. **Agent deleted:** the next scheduled trigger detects the missing agent and archives the deployment at that point.

With no direct call in your logs, the second or third route explains it. All three lead to the same terminal state, in which the schedule has stopped and the deployment can no longer be modified. The two agent routes also record no deployment run, so the run history won't show a failure.